One developer-experience engineer has a single quarter to prepare his company's repositories for Claude Code. He sees many ways to customize it and needs to know what the pieces are and where to begin.

Anthropic's guidance on large codebases calls the ecosystem around the model the harness. It is built from five extension points, each serving a different function: CLAUDE.md files, hooks, skills, plugins and MCP servers. Two additional capabilities round out the setup, namely language server protocol (LSP) integrations and subagents. Anthropic says the order in which teams build these matters, because each layer builds on what came before. CLAUDE.md files come first. These are context files that Claude reads automatically at the start of every session, and they supply the codebase knowledge it needs to do anything well, so the engineer's first task is writing them.